**Reference card: cache-safe substitutes for common changes in a Claude API conversation**

Prompt caching on the Claude API stores a prompt's opening portion, the prefix, so later calls skip reprocessing it and start replying sooner. Several ordinary changes can restart that cache. Use this card when a conversation is under way and something needs to be different.

| You want to | What puts the cache at risk | What to do instead |
|---|---|---|
| Give the model new instructions | Rewriting `system` | Append a mid-conversation system message |
| Adjust effort for part of the work | Changing effort at the top level of the request | Set per-message effort |
| Use another model, tool set or request setting | Changing it between calls | Hold the configuration steady for the whole conversation |
| Shorten the history | Trimming it on the client every turn | Use context editing or server-side compaction |

**On the first two rows.** Both substitutes are append-only: they add something new to the conversation and leave what was already sent untouched.

**On the third row.** The model, the tool definitions and request settings can each restart the cache when they differ from one call to the next. Edits to `system` or `tools` belong between conversations.

**On the last row.** The difference is how often the restart occurs. Client-side trimming on every turn means a restart on every turn. Context editing, which clears older content on the server, causes one only when it clears. Server-side compaction causes one only when it summarizes.